"Traditional automation follows predetermined paths, while AI agents can adapt, learn, and make informed decisions based on the broader context and history of your environment." This comparison was offered as a response to a problem that detection engineering left unsolved. Detection engineering helped quiet noisy alerts, yet analysts still had to work through massive volumes of security signals at human speed. The view belongs to Jack Naglieri, who founded Panther and was quoted in Anthropic's case study of the company.